A design tool lets users pick a template and add a short free-text note, and Claude then writes the caption. Launch is near, Enterprise Frontier Safeguards (EFS) is part of the offer, and the team can't agree on whether the note gives users real control over Claude.

The open question is whether the offering is promptable (open-ended instructions and output) or non-promptable (one or both reliably limited). When that's unclear, contact your Anthropic account team before going live. The message should describe three things:

- What end customers, your own customers, can enter
- What they see
- How you enforce the limit

Until an answer arrives, treat the offering as promptable. For this team, that means planning on each end customer being eligible for EFS when first served with it.